**Q: New to Claude Code Desktop here. My Mac is already running as many iOS simulators as it allows, and other sessions have them all. Is my task stuck?**

A: Not necessarily. The limit is about one running simulator per 8 GB of your Mac's memory. At that limit, Claude still boots a shut-down simulator if you named it, or if the task needs its device model or iOS version. Otherwise, if no simulator comes free while Claude does other work, it asks you before booting another. That asking requires Claude Desktop v18.35363.0 or later.

The iOS Simulator pane is a public beta on macOS for Pro, Max, Ultra, Team, and Enterprise plans, excluding third-party providers and Enterprise organizations with a HIPAA configuration enabled.